**On Claude Models on Google Cloud (Anthropic managed), can I read rate limits and pull the old usage report by API? What else is there?**

Yes to both. Using the organization-level base URL and the platform's credentials, you can call these Admin API endpoints:

- **Rate Limits API**, reads only: `GET /v1/organizations/rate_limits` and `GET /v1/organizations/workspaces/{workspace_id}/rate_limits`.
- **Legacy Usage and Cost API**, the usage endpoint: `/v1/organizations/usage_report/messages`.
- **Usage and Cost Analytics API** (beta): `/v1/organizations/analytics/usage` and `/v1/organizations/analytics/cost`.
- **Workspaces:** create, get, list, update and archive on `/v1/organizations/workspaces`.
- **External keys**, for customer-managed encryption keys (CMEK): create, get, list, update and delete on `/v1/organizations/external_keys`.
- **Telemetry destinations API**, for sending OpenTelemetry traces to your observability platform.